Turning a question asked in ordinary language into real-world signals that support decision-making is the purpose Carbon Arc states for its MCP server. According to the company, the conversion works by giving access to proprietary data, and the product acts as a data infrastructure layer. In the Claude marketplace, this product is the Carbon Arc MCP Server, whose listing carries the tagline "Data infrastructure for the AI economy."